Anthropic says it is investing in healthcare for the long term. On its Claude healthcare solutions page, under the heading "Your partner in better care," the company points to a dedicated healthcare team, an expanding network of data partners and capabilities that grow with the customer. The data partners it gives as examples are Function, HealthEx, Apple Health and Android Health Connect.